Oluwaseun's automation relabels access groups for a Claude Enterprise organization, and one run comes back with HTTP status 403. His handler logs only the status number, so he cannot tell which failure he hit.

The Claude API's Update RBAC Group endpoint, `POST /v1/organizations/rbac_groups/{rbac_group_id}`, puts a specific code in the response body at `error.details.error_code`. The code listed for this endpoint is `sandbox_egress_restricted`, which comes with HTTP status 403. His handler should read that nested field, log it beside the status, and compare it with `sandbox_egress_restricted`.

That check should not be the only branch, because this method, like any other, can also return the Claude API's general HTTP errors. A fallback path that records the status and body covers those. Separately, the RBAC Groups API is available to Claude Enterprise organizations only, and groups provisioned by an identity provider (source type `"scim"`) cannot be modified through it.